The volunteer coordinator of a community garden knows what he needs from new members: their names, the days they can help and whether they have tools. He has no wish to lay out a form field by field. With the Jotform connector for Claude, he can skip that step. He describes what he wants to collect, and Jotform generates a complete form from the description.

The first version does not have to be final, because the form can be refined through conversation. He might write that he wants a sign-up form with those three items, look at the result, and then ask for an optional comments field. Jotform's marketplace listing shows the same style of request: "Create an employee satisfaction survey with a 1–5 rating scale, department field, and optional comments."